**Q: My output preference is Notion, but Notion isn't connected. Growth-pulse falls back to the HTML page, right?**

Right. The growth-pulse skill in Anthropic's Small Business plugin tells Claude to fall back to the visual artifact (the HTML page) if Notion or Canva is not connected, and to say that this is the reason. Otherwise, an owner whose preference is docx, md, notion or canva gets the same content in that form. That means a DOCX file, a markdown file, a Notion page created via the connector at a named destination and never overwriting, or a Canva Doc created via the Canva connector. Canva output is a new design each run, named with the date, and tables become lists.